**Q: What does the chat reply look like at the end of a portfolio-rebalance-review run?**

A: It follows what the skill calls the Summary-First Convention. In Anthropic's Claude for Financial Advisors plugin, the portfolio-rebalance-review skill tells Claude to open the chat response with the Executive Summary that opens the review's markdown file. These must be the same sentences, not a paraphrase and not a second summary written for chat. Claude then offers two to four directions to go deeper, while the tables stay in the file. The directions and the export question, which asks whether the advisor wants the output in another format, form the reply's closing pair, with nothing placed between them.